# The findings table and severity scale in the audit-xls skill

The audit-xls skill is a set of instructions for checking spreadsheets for formula accuracy, errors and common mistakes. It belongs to the earnings-reviewer agent plugin in Anthropic's GitHub repository anthropics/financial-services. Its last step, Step 4, tells Claude how to present what the audit found.

## The table

Claude is told to output a findings table with seven columns:

```
| # | Sheet | Cell/Range | Severity | Category | Issue | Suggested Fix |
|---|---|---|---|---|---|---|
```

The first column numbers each finding. Sheet and Cell/Range locate it in the workbook, Severity and Category classify it, and the last two columns state the problem and propose a remedy.

## The three severity levels

The Severity column takes one of three values: Critical, Warning or Info.

**Critical** is for wrong output. The skill's examples are a balance sheet that doesn't balance, a broken formula, and cash that doesn't tie. In the skill's cash tie-out check, cash ties when ending cash on the cash flow statement equals cash on the balance sheet in every period.

**Warning** is for things that are risky. The skill names hardcodes, inconsistent formulas and edge-case failures. A hardcode inside a formula looks like the `1.05` in `=A1*1.05`, which should be a cell reference. An inconsistent formula is one that breaks the pattern of its neighbors in a row or column.

**Info** is for style and best practice, with color coding, layout and naming as the listed examples.